**Are there prerequisites beyond a write-scoped key before I can put repositories and credentials into a Claude Tag Bundle?**

Yes. Your organization must be enabled to run Claude's sessions in the cloud. Without that, the Claude Tag API (a beta for Claude Enterprise organizations) blocks adding repositories or plugins to a Bundle, and it blocks both adding and updating credentials or domain entries. Those requests return status `403` with the code `remote_sessions_not_enabled`:

```text
adding {repositories, Plugins, credentials, or domains} through the Claude Tag API is not enabled for this organization
```

The part in braces varies. Since the limit sits on the organization, holding the `write:claude_tag` scope doesn't lift it. Ask your Anthropic account team what your organization can change.